A support engineer returns from lunch and wants a one-off look at what happened to a network access request that an agent filed from an OpenShell sandbox. The sandbox-local policy API at `http://policy.local` reports the immediate state of one proposal, identified by a chunk ID taken from `accepted_chunk_ids` in the submission response:

```
GET /v1/proposals/{chunk_id}
```

According to NVIDIA's OpenShell Policy Advisor guide (v0.1.2), the response has three fields. `status` is `pending`, `approved` or `rejected`. `rejection_reason` is the reviewer's free-form note and is set only on reject. `validation_result` is the verdict that the gateway's prover, which examines proposed policy changes, gave on this chunk, and it may be empty. To await a decision, the guide says to use the `/wait` endpoint instead of polling this one.